**Where a streaming client learns of a schema mismatch**

Watching for HTTP errors won't reliably catch a structured outputs mismatch on the Claude API, because the response normally has a 200 status code. Looking in `stop_details` won't help either: it is `null` (Python `None`, Ruby `nil`, Java `Optional.empty()`). The signal is the stop reason, which a stream delivers in its `message_delta` event. Models later than Claude 5.5 can set it to `schema_enforcement_failed`. Amazon Bedrock and message threads are among the exceptions that can give a different result, including an error.